**Division of duties: who maintains what in a private SPIRE federation**

This plan covers a company whose services reach the Claude API through Workload Identity Federation with JWT-SVIDs (SPIRE's signed identity tokens). Its discovery endpoint is not public, so its Anthropic federation issuer holds an inline JSON Web Key Set (JWKS).

**SPIRE operators** configure a BundlePublisher plugin on SPIRE Server: `aws_s3`, `gcp_cloudstorage` or `k8s_configmap`, with `format = "jwks"`. On every rotation it pushes the JWT signing keys to external storage.

**Anthropic organization administrators** own the next step, which is updating the issuer's inline keys through the Admin API. A new key goes in before workloads start presenting it. A superseded key comes out after tokens signed with it have expired. The removal is mandatory, because Anthropic trusts a stale inline key indefinitely.

**Application teams** choose how the Anthropic SDK obtains the JWT-SVID:

- *From a file.* The spiffe-helper sidecar writes the token and the SDK reads it. This needs the least code and is supported in every SDK language.
- *From a token provider.* The application fetches the token from the SPIFFE Workload API without spiffe-helper. It needs a client library in its language, such as the mature py-spiffe (Python) or go-spiffe (Go).

Java teams use the file, since the Anthropic Java SDK accepts no token provider. All other SDK languages may use either method.

Teams on the file set `ANTHROPIC_IDENTITY_TOKEN_FILE` to its path, such as `/var/run/secrets/anthropic.com/token`, along with `ANTHROPIC_FEDERATION_RULE_ID`, `ANTHROPIC_ORGANIZATION_ID`, `ANTHROPIC_SERVICE_ACCOUNT_ID` and `ANTHROPIC_WORKSPACE_ID`. In Python, `anthropic.Anthropic()` then needs no arguments. The SDK rereads the file for every exchange, which picks up the latest rotated SVID.